A mechanical engineer keeps missing two kinds of change: comments left on design documents he co-writes, and movement on the team's task board. He asks whether a regular summary would catch them.

The digest skill in Anthropic's Enterprise Search plugin, which has Claude summarize recent activity across connected tools, has gathering steps for both.

For cloud storage, Claude finds documents recently modified or shared with the user. It also notes new comments on docs the user owns or collaborates on, which covers the engineer's co-written designs.

For the project tracker, Claude gathers three things: tasks assigned to the user, whether new or updated; tasks completed by others that the user follows; and comments on tasks the user is involved with.

These steps draw on connected sources, so the engineer needs his cloud storage and project tracker connected.